`eventHandlers` is the JavaScript object at the center of the dispatch example in the WebSockets event reference of the Zoom plugin for Claude. It maps Zoom event names such as `'meeting.started'` or `'recording.completed'` to functions. The message listener parses each incoming message, looks up the function by event name, passes it the payload, and logs the event as unhandled when no function is registered.

```javascript
ws.on('message', (data) => {
  const event = JSON.parse(data);
  const handler = eventHandlers[event.event];
  
  if (handler) {
    handler(event.payload);
  } else {
    console.log(`Unhandled event: ${event.event}`);
  }
});
```